Setup for a remote MCP server, meaning a third-party server whose tools Claude uses through the Anthropic MCP connector API, has three steps:

1. Review the documentation for the particular server you plan to use.
2. Make sure you have the authentication credentials that it requires.
3. Follow the connection instructions that the company behind the server provides, which are specific to that server.

Connect only to a server that you trust.